An organization that runs Claude for M365 against its own Vertex AI, Bedrock, Azure, or gateway endpoint will find that Claude cannot search Microsoft's icon library in PowerPoint. Users who remember Claude doing so are not mistaken, since earlier add-in versions included the capability in such setups as well. The missing feature is icon search, which third-party platform deployments no longer offer.